**I searched the activity types for "efficient mode" and got nothing. Which event covers turning it on?**

The type name uses different words: it's `org_model_low_agentic_mode_updated`. The Compliance API feed at `GET /v1/compliance/activities` records it when an administrator switches efficient mode for unified Chat and Cowork on or off, either for an organization or for a role. Its boolean `enabled` reports the resulting state, so `true` means efficient mode is now on and `false` means it's now off. Use `principal_type` and `principal_id` to see which organization or role was affected.

```
GET /v1/compliance/activities?activity_types[]=org_model_low_agentic_mode_updated
```